In the Claude API advisor tool (beta), `max_tokens` affects what the executor model reads once the cap is hit. The field bounds the advisor model's total output per call, thinking plus text. If the advisor's output reaches the cap, a truncation note is appended to the advice that the executor, the request's top-level `model`, sees. This definition sets the cap at 1024 tokens:

```json
{
  "type": "advisor_20260301",
  "name": "advisor",
  "model": "claude-opus-5",
  "max_tokens": 1024
}
```